# The Merchant Agent in Anthropic's Commerce Blueprint

One of the two reference agents in Anthropic's blueprint for commerce agents on Claude is built for the seller rather than the buyer. This merchant agent supports the people running the store, and its answers draw on their own data. Anthropic's sample question is "what should we discount to clear last season's inventory?"

Four kinds of work fall within its scope. The first is answering questions about sales performance, such as which products are selling and which are not. The second is inventory tracking, where the agent raises problems proactively; Anthropic's example is an item about to sell out before a promotion starts. The third is recommending pricing and promotions, with the store's own sales history as the basis. The fourth is drafting marketing campaigns to move the products that need moving.

Because the agent can volunteer suggestions as well as respond to questions, the blueprint places a person between proposal and action. When the merchant agent proactively suggests a change, someone has to approve it before anything goes live. The agent watches the store, and the final decision stays with its users.

In the blueprint's repository, these capabilities are delivered as skills in four groups:

- sales analytics
- catalog and inventory management
- marketing and promotions
- in-portal UI, for example charts and dashboards

The first three groups cover the agent's analysis, inventory, pricing and campaign work, and the last covers how information is displayed to the merchant.